When reviewing a planned change to the key that protects your Claude data, ask first whether you can back out. You can if you disable the key or revoke Anthropic's access, though retention periods keep running and requests that failed in the meantime aren't retried. Rotation needs no rollback at all. You can't back out of attaching a key or deleting its record in Claude, and Anthropic can't reverse a deletion in your key management service. These rules apply to customer-managed encryption keys (CMEK).